`file_path` identifiers in the Claude Office add-in's `access_policies` gate only the open document. Uploads have no path, so they never match `uploaded_file`. A document with no path, either unsaved or one Office can't report a path for, never matches a `deny` and is refused under an `allow` list. After a save to a new location, the new path is used once the pane regains focus. Add-in versions released before `file_path` drop any statement that contains it, so these identifiers belong in their own statements, which lets older versions still apply the label rules.